Leaving the file untouched unless the old text occurs exactly once keeps `str_replace` edits safe in the Claude API's text editor tool (`str_replace_based_edit_tool`). In Python, read the file with UTF-8 encoding, count occurrences, and return an error string early for none or for several. The file is opened for writing only in the single-match branch of `safe_replace`:

```python
def safe_replace(file_path, old_text, new_text):
    """Replace text only if there's exactly one match."""
    with open(file_path, "r", encoding="utf-8") as f:
        content = f.read()

    count = content.count(old_text)
    if count == 0:
        return "Error: No match found"
    elif count > 1:
        return f"Error: Found {count} matches"
    else:
        new_content = content.replace(old_text, new_text)
        # Write ? for invalid Unicode, since an error here would leave the file empty
        with open(file_path, "w", encoding="utf-8", errors="replace") as f:
            f.write(new_content)
        return "Successfully replaced text"
```